Kenji maintains his engineering group's incident write-up workflow for Claude and revises it most weeks as gaps turn up. After each revision he sends a fresh file around, and half the group ends up running an older copy.

The workflow is a Claude plugin, a group of files that teaches Claude a specific job, and sharing one with teammates doesn't happen on its own. A `.plugin` file is one way to pass it along, but hosting the plugin on GitHub suits Kenji better, because that lets teammates get his updates. He keeps refining the plugin, hosts it on GitHub, and points the group there instead of emailing attachments. Other options exist as well: an admin can provision a plugin across the organization, and Team and Enterprise users can select Share for specific people.